To brief the incoming oncall on an incident, a handoff report first explains it in one plain sentence, ahead of metric or monitor names. It then quantifies the impact (number, unit, window, percentage) and says who noticed first. Next comes the confirmed cause with linked evidence and the change that fixed it, flagged if temporary, or else "undiagnosed, contained by `<action>`". Last is the linked metric or query that would reveal a recurrence. Labeled What happened, Impact, Cause and fix, and Watch for, under a heading with date, title, severity, start-to-mitigated time, timezone and links, these lines form the incident block of claude-tag-oncall's `oncall-handoff` template.